# Problem Inversion Strategies in the Bio-Research Plugin

The Bio-Research plugin in Anthropic's knowledge-work-plugins GitHub repository contains a skill called scientific-problem-selection. One of that skill's reference files, `07-problem-inversion.md`, is titled Skill 7: Problem Inversion Strategies ("Turn It On Its Head"). It addresses researchers who have hit an obstacle, and its advice is to reframe or invert the problem instead of pushing harder on the current approach.

The core principle is to "turn a problem on its head", and three strategies follow from it: unfix parameters; when goal A cannot be achieved, achieve a comparable goal B; and ask "I have the answer; what is the question?"

The first strategy, Unfix Parameters (In Crisis Mode), suits run-of-the-mill issues in project execution. It takes the technique covered in Skill 4 and applies it in a crisis by letting a "sacred" fixed parameter float. For each fixed parameter, the researcher asks what would happen if it floated, what alternatives exist, and which would be easier, faster or more informative.

Comparable Goal Substitution, the second strategy, is reserved for existential threats, meaning that the original goal cannot be achieved. The researcher pursues a different but equally valuable goal and replaces "I failed to do X" with "The world needs Y instead, which I CAN do."

The third strategy, Answer Seeking Question, belongs to end-of-project challenges of interpretation, framing or application. The data have produced an answer, but not to the question originally asked. Instead of concluding "This doesn't answer my question", the researcher asks "What interesting question does this answer?"